Anthropic's binder-gauntlet skill, from the anthropics/life-sciences repository, describes itself as a method-only skill for checking designed protein binders. It uses no network access and makes no model calls. The sequence checks in Part B, its developability profile, run with a script bundled in the skill that needs python3 and the standard library only. For structure-based checks it relies on whatever the session already has: structure predictors, and python structure libraries such as biopython, freesasa and DSSP.